A warehouse IT technician has just installed Anthropic's Operations plugin and wants written instructions for the weekly restart of the label printers. His question is simply what to type to get started. The plugin's runbook skill, which produces step-by-step procedures for recurring tasks, is invoked with the slash command `/runbook`. After the command comes an argument that gives the process or task, and the skill's argument hint reads `<process or task name>`. Its usage line is:

```
/runbook $ARGUMENTS
```

In his case, the argument is the name of the job he wants documented:

```
/runbook weekly label printer restart
```

The Operations plugin's commands all work standalone, with the user supplying context and details, so he can run `/runbook` without connecting any other tool and describe the restart himself.